# Troubleshooting: earlier reasoning disappears on Claude Fable 5.2 or Claude Mythos 5.2

**Symptom.** A conversation on the Messages API continues without any error, but reasoning from earlier turns was not carried forward.

**Background.** Adaptive thinking is permanently on for Claude Fable 5.2 and Claude Mythos 5.2: the model decides when and how much to think. Turning thinking off isn't a workaround, because `thinking: {type: "disabled"}` returns a 400 error, as does `thinking: {type: "enabled", budget_tokens: N}`. Thinking blocks are the parts of a conversation that carry the model's reasoning, and two situations drop that reasoning while the request succeeds.

**Cause 1: the conversation changed models.** Certain switches discard the conversation's reasoning and raise no error. Going back to Claude Fable 5.1 is one of them. Before moving a conversation onto or off either 5.2 model, find out whether that particular switch keeps the reasoning.

**Cause 2: the blocks came from a different account.** Thinking blocks from these two models are account-bound. They work in the account that produced them or in an account linked to it, and nowhere else. If any other account sends one, the API removes the block before the model receives it and completes the request normally.

**Confirming cause 2.** On the Claude API and on Claude Models on Google Cloud (Google managed), send this beta header value:

```text
thinking-binding-controls-2026-08-01
```

The response then lists every block dropped this way in `input_transformations`, each with `reason: "organization_binding_mismatch"`. If those entries appear, continue the conversation from the account that produced the blocks or from one linked to it.